To show how much each topic counted on a professor's earlier exams and how much it may count this time, a forecast lays the topics out in a table. For every topic it gives the average past exam weight as a percentage, marks syllabus coverage as yes, partial or no, and assigns a forecast weight of heavier, stable or lighter. This historical subject-weighting table is part of the template that the law-student plugin's `exam-forecast` skill uses, in Anthropic's claude-for-legal GitHub repository.